"How many errors do we get before Anthropic cuts us off?" asks the developer of a moving-company quote tool. He has built a counter that pages him after ten failed agent notifications, because one event type occasionally crashes his handler.

The counter measures the wrong thing. For Claude Managed Agents webhooks (beta), the reason `auto-disabled after sustained delivery failures` is triggered by how long the endpoint has been failing without interruption. The number of failed deliveries isn't the trigger. A single `2xx` response resets the window, so one event that fails intermittently can't disable the endpoint.

A closer match is an alert on an unbroken stretch of failures since the last `2xx`. The crash still deserves a fix, because an event is dropped after its final attempt fails. A `3xx` response or a non-public address disables the endpoint immediately, regardless of this window.